Joining a Zoom Video SDK session from a Linux app depends on having `sessionName`, `userName` and the role type resolved beforehand. The app also needs a session JWT token, which the backend generates, while the SDK Key/Secret that serve as the Video SDK app credentials stay stored server-side. This set of requirements is the credentials check in the Video SDK Linux preflight runbook, a file of the partner-built Zoom plugin in Anthropic's knowledge-work-plugins GitHub repository.